**Q: Our dashboard tracks average latency per Claude API call. Is that the right number to optimize?**

Not on its own. Latency for a Claude API application is judged per completed task, using the wait your users actually feel. One task may span many calls, so a per-call figure can miss what a person sits through. Four measures name where a wait comes from:

- **Time to first token:** how long until the response starts.
- **Time to first visible output:** how long until the first text or the start of a tool call arrives.
- **Time to finish:** how long until the response is complete.
- **Output speed:** tokens per second between the first token and the last.

Decide what your users are waiting for, then use these four to locate the delay.